**Q: How often may an end customer be moved to a different EFS user profile?**

Ideally never. Under Enterprise Frontier Safeguards (EFS), the user profile assigned to an end customer (one of your own customers to whom you offer EFS) shouldn't change. The profile's ID is what you send on each request to attribute it, and that assignment is meant to stay the same.

When a change is necessary, the limit is one change in any 30-day period. Note the wording: it is any 30-day period, not a calendar month. A change on March 25 followed by another on April 3 falls in two different months but breaks the limit, because both changes land within the same 30 days.